# Who decides which MCP servers Claude Code connects to

MCP (Model Context Protocol) is an open standard, and Claude Code connects to servers that implement it. Out of the box, the choice of server belongs to the user: anyone running Claude Code can connect whichever MCP server they like.

A listing in the Anthropic Directory (https://claude.ai/directory) does not move that judgment to Anthropic. Connectors are reviewed against Anthropic's listing criteria before they are added to the Directory, yet Anthropic neither security-audits nor manages any MCP server.

An organization's administrator can narrow the default. The available restrictions run from deploying a fixed, approved set of servers to turning MCP off entirely, and the administrator can also supply servers to every user. These controls apply to the servers that Claude Code loads itself, which includes the claude.ai connectors it fetches.

Three mechanisms do the work:

- **`managed-mcp.json`** is a file that deploys a fixed set of servers.
- **`managedMcpServers`** is a managed setting that provides servers next to the ones users add.
- **`allowedMcpServers` and `deniedMcpServers`** filter the servers that users configure.

At the lightest end of the range sit two patterns. The "denylist only" pattern uses `deniedMcpServers` to block servers known to be bad. The "no restrictions" pattern lets users add anything, and the administrator gets it by deploying no managed MCP configuration at all. An organization that uses the Enterprise Admin Console has one more thing to check for that pattern: the **Allow local MCP servers** switch has to stay on.